Seven numeric fields describe the audio format in the Zoom plugin's `@zoom/rtms` SDK Quickstart example: `contentType: 2` for RAW_AUDIO, `codec: 4` for OPUS, `sampleRate: 3` for 48kHz, `channel: 2` for stereo, `dataOpt: 2` for AUDIO_MULTI_STREAMS, `duration: 20` for 20ms chunks and `frameSize: 960` for samples per frame. They are set before the client joins with `client.join(payload)`, and the method that takes them is `client.setAudioParams`.

```javascript
client.setAudioParams({
  contentType: 2, codec: 4, sampleRate: 3, channel: 2,
  dataOpt: 2, duration: 20, frameSize: 960
});
client.join(payload);
```